Ben, a solo developer making a language-tutoring app, wants to set up his first AI feature in LaunchDarkly with a couple of model and prompt options. He gets stuck at the very first choice, because there are two modes and he doesn't know which suits his app.

The configs-create skill in the LaunchDarkly plugin for Claude creates and configures configs in LaunchDarkly, and it begins with that choice. It helps the user choose between agent mode and completion mode. It then helps create the config, add variations with models and prompts, and verify the setup. For Ben, the result is a config for his tutor with a variation for each model and prompt option he wants to try. Once the plugin is installed and he has signed in to LaunchDarkly, he can ask Claude in plain words or run the skill himself:

```
/launchdarkly:configs-create
```